A weather-modeling group spent last spring deploying machines that execute its agent's simulation scripts in-house, while hosted Claude Managed Agents ran the sessions. Now the group is installing its own server as well, and the budget draft includes a whole new set of those machines.

That line can be dropped. The group's arrangement is self-hosted sandboxes with the hosted service, and the workers behind it can be reused with a self-hosted Claude Managed Agents server. They don't switch over by themselves, though: existing workers need reconfiguring so that they point at the new server. The group should do that before testing and keep one worker polling each `self_hosted` environment, since a session without a worker still starts and then stalls, with no error, at the first call that needs one.